**Troubleshooting saved logins in Claude**

These entries cover saved logins, the beta feature that stores a website username and password so Claude can sign in for you in its browser. It is rolling out gradually on Pro, Max, and Ultra plans in the US.

**No option to save appears on the sign-in card.** The site may be one that can't be saved, or the feature may not have reached your account yet. Some browsers and older apps can't use passkeys for this purpose, so update the app or browser, or try Claude on the web.

**Your saved logins are missing while you travel.** The feature is available only while you're in the US. Abroad, you can't see or manage your logins until you return. Scheduled tasks you approved earlier keep signing in during the trip; delete the task or log out of all devices to stop one.

**Claude needs a password you already saved.** It may have expired, since saved passwords last 90 days from the last save. Enter it again the next time Claude tries to sign in. If the login used "Always allow," the mode where Claude signs in without asking, you may need to turn that on again.

**Your passkey is missing.** Look on your other devices first, or select "Use your phone" and scan the code. If the passkey is gone, select "Start over" on the sign-in card or in your saved logins. This permanently deletes the logins locked with that passkey. Your accounts on those sites aren't affected, and Claude may remain signed in where it already was.